**Q: I figured each replicate needs its own sample name in the nf-core/atacseq samplesheet, and that I can leave the second FASTQ blank for single-end reads. Is that right?**

Neither assumption matches the bio-research plugin's reference for nf-core/atacseq 2.1.2. Replicates of one condition share the same `sample` name and are told apart by the `replicate` number. Paired-end data is required, so `fastq_2` has to be filled in.

The samplesheet is a CSV file with four columns, all required: `sample` identifies the condition or group, `fastq_1` holds the absolute path to R1, `fastq_2` holds the absolute path to R2, and `replicate` is an integer.

```csv
sample,fastq_1,fastq_2,replicate
CONTROL,/path/to/ctrl_rep1_R1.fq.gz,/path/to/ctrl_rep1_R2.fq.gz,1
CONTROL,/path/to/ctrl_rep2_R1.fq.gz,/path/to/ctrl_rep2_R2.fq.gz,2
TREATMENT,/path/to/treat_rep1_R1.fq.gz,/path/to/treat_rep1_R2.fq.gz,1
TREATMENT,/path/to/treat_rep2_R1.fq.gz,/path/to/treat_rep2_R2.fq.gz,2
```